**Migrating an idle-driven tool loop**

Many clients built before async tools follow one pattern: wait until the session goes idle, then execute whatever calls the idle event lists. That pattern breaks once a Claude Managed Agents (beta) session has async tools enabled, because the agent continues working while calls are open and one call can be listed repeatedly. The trigger moves to the event that announces the call itself, for example `agent.custom_tool_use`. If a later `session.status_idle` event lists a call that was already started, the client must not run it again.